**Q: Claude Tag counts are null. Why?**

The daily, weekly and monthly Claude Tag fields in Get Activity Summaries (`GET /v1/organizations/analytics/summaries`, Claude Enterprise) return null in three situations. The first is a day with no measured value. The second is a request for which Claude Tag data cannot be read. The third is a response scoped to an RBAC group with `filter[]=rbac_group_id:{id}`: the counts include Slack users who have not linked a Claude account, and such a user belongs to no group. Check whether your request carries a group filter first. This applies to `claude_tag_daily_active_user_count`, `claude_tag_weekly_active_user_count` and `claude_tag_monthly_active_user_count` alike. A missing key is a different case and means that the deployment does not offer Claude Tag reporting.